**I typed a long reply to a stopped background session in Claude Code, and it refused because the conversation was open somewhere else. Do I have to retype everything?**

Usually you don't. When agent view (`claude agents`, in research preview) won't open a session because another Claude Code process on the machine has its saved conversation open, Claude Code saves the reply you typed with that refused attempt. It sends the reply the next time the session starts. The exception is a reply prefixed with `!` or `/`, which isn't saved, so you would need to enter that one again once the session opens.